**Q: Same Claude Code rule, `Edit(/src/**)`, seems to match different folders depending on which settings file holds it. What's the logic?**

A pattern with one leading slash (`/path`) anchors at a directory associated with the settings source that defines it:

* Project settings (`.claude/settings.json`), local settings (`.claude/settings.local.json`), CLI flags and session rules resolve it to `<primary working directory>/path`.
* User settings (`~/.claude/settings.json`) resolve it to `~/.claude/path`.
* A file passed with `--settings <file>` resolves it to `<directory of file>/path`.

So `Edit(/src/**)` covers the `src` folder of your primary working directory in project settings, but `~/.claude/src/**` in user settings. When you add a rule through the `/permissions` command, its anchor depends on the settings file you save it to.